A product manager asks Claude Code to compare models on Sierra's airline tasks and wonders whether it will leave out a model to make the job cheaper or faster.

The eval-audit-and-sweep skill, from the Picking the Right Model workshop in anthropics/cwc-workshops, addresses this in its tau2-bench reference. The sweep's cell list, where a cell is one combination of model, thinking setting and effort level, covers `claude-haiku-4-5` with 2 cells and `claude-sonnet-4-6` and `claude-opus-4-7` with 6 cells each. The skill's instruction to Claude reads: "Drop a model from this list only if the user lacks API access to it; do not trim for cost or time." If her key reaches all three models, all three stay in the list. If she lacks API access to one of them, that model's cells may be dropped.